**Does a year-old Enterprise key get cut off?**

**Q:** Our nightly job manages our Claude Enterprise organization with an `sk-ant-api01-` key that someone made in claude.ai about a year ago. A teammate says these keys die after twelve months. Should I expect the job to break soon?

**A:** No, your teammate is mistaken. That credential is an Enterprise Admin API key, the Admin API key that a Claude Enterprise organization uses, and it doesn't expire. Age alone won't stop your job.

You can still retire the key when you choose. Create a new one in claude.ai, move the job over, confirm that its calls succeed, and then delete the old key on the API settings page (**API** under **Organization settings**).